Theo, a freelance illustrator, liked last month's summary of his Claude habits and wondered whether it would still be there after he tidied up old conversations.

The summary is Claude's monthly recap, shown on the Reflect page for Free, Pro, Max and Ultra plans with memory on. A recap stays stored until one of these things happens: you delete it, a chat or session that it used is deleted, or you delete your account. A new recap can also replace or remove the one covering the same months. In some cases, a recap can stay stored for longer.

Theo's cleanup therefore matters. If he deletes a chat that the recap drew on, he should expect that stored recap to go as well, and a newer recap for the same months may take the place of the one he liked.